**Tool Reference: The Gemini MCP Plugin for Claude**

The Gemini MCP plugin, which links Claude to the Gemini digital-asset exchange, lists 19 tools. Every name begins with the prefix `gemini_`. Grouped by subject, they cover market data, account data, authentication status, networks and assets, and prediction markets.

*Market data.* Nine tools, the largest group, concern the exchange's public markets:

- `gemini_list_prices`
- `gemini_list_symbols`
- `gemini_get_symbol_details`
- `gemini_get_ticker`
- `gemini_get_ticker_v1`
- `gemini_get_order_book`
- `gemini_list_candles`
- `gemini_list_derivative_candles`
- `gemini_list_market_trades`

Tickers appear twice in this group, as `gemini_get_ticker` and `gemini_get_ticker_v1`. Candles also appear twice, with a separate tool named for derivatives.

*Account data.* Five tools concern the user's own Gemini account:

- `gemini_list_balances`
- `gemini_list_derivative_positions`
- `gemini_list_orders`
- `gemini_get_order_status`
- `gemini_list_trades`

*Authentication status.* One tool, `gemini_auth_status`, sits alongside the account tools.

*Networks and assets.* Two tools are network-related, `gemini_get_network` and `gemini_get_assets_for_network`.

*Prediction markets.* The last two tools are `gemini_list_prediction_events` and `gemini_get_prediction_event`.

The groups add up to the full set: nine market-data tools, five account tools, one authentication tool, two network tools and two prediction-market tools make 19. Two similar names are easy to confuse. `gemini_list_market_trades` belongs with the public market data, while `gemini_list_trades` belongs with the user's account data.